**How to Work Through the Review Checklist on a Draft of Board Minutes**

The board-minutes skill in Anthropic's corporate-legal plugin (GitHub repository anthropics/claude-for-legal) attaches a review checklist to each draft of board or committee minutes. The checklist opens with the line "REVIEW CHECKLIST — please verify before circulating:" and has nine items. Take them in order.

1. Compare the directors listed as present or absent with actual attendance.
2. Confirm that the quorum is correct.
3. Read each resolution against what the board actually approved, checking the wording carefully.
4. Check that votes are recorded correctly, and note any abstentions or dissents.
5. Make sure the exhibits are numbered and referenced correctly.
6. Ask whether any executive sessions were held. If so, add a separate executive session note.
7. Ask whether any conflicts of interest were disclosed. Where it applies, note the director's recusal.
8. Fill in the time of adjournment.
9. Confirm that outside counsel has reviewed the draft, if your company's process requires that step.

Completing the list is work for a person, because the skill stops at the draft. It does not finalize minutes, and attorney review is required before they circulate. Distribution is also outside its role. The attorney reviews the output, edits it and sends it out through their own process.